**Do HIPAA readiness or zero data retention change which local sessions the Compliance API returns?**

Yes, each one removes sessions from what Anthropic's Compliance API includes. Local sessions are the ones that run on users' machines.

- **Zero data retention:** any local session for which it is in effect is excluded.
- **HIPAA readiness:** in an organization that has it enabled, local sessions from products other than Cowork and Claude Code are excluded.

HIPAA readiness also affects how long transcripts last. Local session transcripts in those organizations are retained for 30 days, compared with the default of 6 years (or a finite custom conversation retention period) elsewhere.